**Support reply: "Can I poll one project for new activity?"**

Hello,

You sent `project_ids[]` together with `order_by=updated_at` to the Compliance API remote session list and received a 400. That is expected. When ordering by `updated_at`, the only filter allowed besides the `updated_at.*` bounds is `organization_ids[]`. The reverse also holds: `updated_at.*` filters are rejected unless `order_by=updated_at` is set. Activity-ordered requests also have their own rate limit, and their first-page lower bound must fall within the last 30 days.

To list the project, use the default order:

```bash
curl --fail-with-body -sS -G \
  "https://api.anthropic.com/v1/compliance/apps/sessions/remote" \
  -H "x-api-key: $ANTHROPIC_COMPLIANCE_ACCESS_KEY" \
  -H "anthropic-version: 2026-10-21" \
  --data-urlencode "organization_ids[]=91012d09-e48b-438e-a489-1bebfd8fa6f9" \
  --data-urlencode "project_ids[]=chan_01Hq7ZkXw3Tn5vB8mRc2LdPy"
```

Your key reads several Claude Enterprise organizations, so the project's `organization_uuid` has to be the single `organization_ids[]` value. A project-filtered request must cover exactly one organization.

If a 400 persists, check these rules:

- You pass between 1 and 10 project IDs.
- Every ID belongs to a project in the new projects experience, shown by `is_coordinated` being `true` when you list projects.
- The projects together hold no more than 5,000 sessions.
- `user_ids[]` is absent.

You also asked whether an organization-wide listing, grouped by `claude_project_id` on your side, is equivalent. It isn't. The unfiltered list omits sessions that started before the Compliance API covered these projects for your organization, and the filter is how you list them. Sessions that started before November 13, 2026 can be absent in either case.

These endpoints are for Claude Enterprise organizations only, and coverage of some products is in beta.